Out of habit, the developer of a subtitle-translation marketplace still appends `scope`, `state` and `redirect_uri` to the Claude login redirect, although his server now submits those values in advance. The duplicates defeat his aim of keeping them out of the browser.

After a pushed authorization request in Sign in with Claude (beta), the redirect has two query parameters: `client_id` and the `request_uri` that `/v1/oauth/par` returned.

```python
from urllib.parse import urlencode

AUTH = "https://auth.claude.com"

def authorize_url(par: dict) -> str:
    query = urlencode({"client_id": CLIENT_ID, "request_uri": par["request_uri"]})
    return f"{AUTH}/oauth/authorize?{query}"
```

`CLIENT_ID` is the app's client ID, and `par` is the dictionary saved in the session. Answer the click with a 302 to this URL while the `request_uri` is valid, which is 600 seconds. The callback check, code exchange and ID token validation (Steps 2 to 4) use the stored `state`, `nonce` and code verifier.